**Spelling the scopes for collaborators on a Zoom task**

Adding, removing and listing collaborators on a Zoom task involves three scope names that do not share one noun form, so one cannot be guessed from another. Per the granular scopes reference in the Zoom plugin (anthropics/knowledge-work-plugins), the exact OAuth strings are:

```
Add     tasks:write:collaborators       tasks:write:collaborators:admin
Remove  tasks:delete:collaborator       tasks:delete:collaborator:admin
Get     tasks:read:list_collaborators   tasks:read:list_collaborators:admin
```

Only the delete scope uses the singular `collaborator`.